**The Allow once / Deny card in Claude Tag**

The Allow once / Deny card is a private prompt that appears in Slack threads when a connector action needs your approval. Claude Tag added it in the Claude Code 2.1.300 release, dated October 14, 2026. With the card, Claude asks for your decision instead of refusing the action. Other people in the thread do not get the card, and all they see is that Claude is waiting on you.